**`claude_artifact_invite_accepted`**

`claude_artifact_invite_accepted` is an activity type in the Claude Compliance API activity feed (`GET /v1/compliance/activities`). It records that someone outside the organization signed in with a verified account, accepted an invitation to an artifact, and can now open it. The activity is recorded in the artifact owner's organization. `invitee_user_id` identifies the person who accepted. The activity also carries `claude_artifact_id` for the artifact, `claude_artifact_invite_id` for the invitation, and `invitee_email`, the address the invitation was sent to, or a placeholder ending in `@accepted-by-link.invalid` if the accepting account has a different address.